**Comparing file stores in Brand Voice discovery: Box, Google Drive, SharePoint and OneDrive**

The discover-brand skill in Tribe AI's Brand Voice plugin for Claude Cowork looks for a company's brand materials. Its search strategies treat four file stores differently.

| Store | What it tends to hold | Where to look | How to narrow results |
|---|---|---|---|
| Box | Often the "source of truth" brand guides, as PDFs or Word documents | Folders shared company-wide or with the marketing or brand team | Box metadata search, by content type or custom attributes |
| Google Drive | Living brand documents in Google Docs and Slides, and brand overview decks in Slides | Team-wide shared drives | Search by owner (marketing team members) to surface brand-owned content |
| SharePoint | PDF brand guides and PowerPoint brand decks in document libraries | Marketing or communications sites first, the most common location for brand docs | SharePoint metadata, for brand-tagged content |
| OneDrive | Possibly working drafts of brand materials | Shared folders | "brand" files, and a "style guide" shared with the organization |

The Box folder names to search are "Brand Guidelines", "Marketing Assets", "Brand Kit", "Style Guide" and "Sales Collateral". Box document queries include "brand guide", "messaging document" and "brand standards". In SharePoint document libraries, the suggested queries are "brand guide", "brand book" and "editorial guidelines".

Box and Google Drive share one tip: in both, searching recently modified brand documents is the way to find the latest version. Box and OneDrive differ in what a match is likely to be, since Box often yields the authoritative guide while a shared OneDrive folder may yield a draft.